A developer at a design studio is writing a small tool that gathers everything attached to a client workshop, including the recap, the documents and the sketches. She has already found the meeting and is about to write the code that reads the response.

The Zoom MCP server's `get_meeting_assets` tool does the gathering. It takes a `meetingId`, which can be a meeting ID or a UUID:

```text
get_meeting_assets
  meetingId: "MEETING_ID_OR_UUID"
```

According to the Zoom plugin's zoom-mcp skill, the result is a meeting-linked asset bundle. In practice it can include AI summary or recap-linked content, recording references, linked documents and whiteboard links. The skill says the bundle can include these items and does not promise every one.

It also gives a warning that bears on her code: "Do not hardcode exact field names without checking a current live response." She should make a real call first and inspect what comes back.